Mei designs the interface for a hiking club's trip assistant. Members say the answers look like unsupported assertions, and she would like something closer to an academic paper, with little numbers and a list at the bottom.

The structured data returned by the Claude API's citations feature, available on all current Claude models, supports that design. It can drive interfaces that show users exactly where information comes from, link directly to source documents, or highlight cited text in context. It can also produce numbered markers such as [1] with a reference list of each cited text and its document. The Claude Cookbook's Python function builds both like this:

```python
citations_list.append(
    f'[{citation_counter}] "{cited_text}" found in "{doc_title}"'
)
text += f" [{citation_num}]"
```

`cited_text` and `doc_title` come from each citation's `cited_text` and `document_title` fields. The function assigns one number per unique pairing of title and text, so a repeated citation reuses its marker.